# Troubleshooting: Workflow subtasks that did not run in a Claude orchestration mode

These entries cover Anthropic's Python orchestration-mode example for the Claude API, configured with `claude-opus-5-6`. In it, the model calls a custom `Workflow` tool with a `subtasks` input, and the function `run_workflow` runs each subtask as a parallel subagent.

**The tool result says "Workflow error: no usable subtasks were provided."** Nothing survived normalization, so the message came back as a `tool_result` with `is_error` true. The helper `normalize_subtasks` takes an array, an array JSON-encoded as one string, or a newline-separated list. Given a string, it tries `json.loads`; if decoding fails, it uses `splitlines()`, or wraps the string as a one-item list when there is no newline. A value that is still not a list yields nothing, and only strings that are non-empty after stripping are kept.

**The result opens with a note about subtasks that were not run.** The call exceeded `MAX_TOTAL_SUBTASKS`. Only the first that many are kept, and the prepended note states how many were dropped so the model can rerun them in a follow-up Workflow call. Raising `MAX_CONCURRENT` does not help, since that constant limits how many subagents run at once, not how many a call may queue.

**One entry reads `(subagent failed: <ErrorType>: <error>)`.** The wrapper `run_one` caught an exception and turned it into this string. The failure is confined to that subagent, and the rest of the run goes on.

**The tool result says "cut off at max_tokens, so not run".** The main loop's response contained `tool_use` blocks but ended with `stop_reason` `max_tokens`. The loop executes none of those calls, whether Workflow or bash. It answers each one with that text and `is_error` true, then continues with another request.